# Decision guide: choosing a thinking display setting for streamed Claude responses

When a Claude Messages API response with thinking is streamed, the text of each thinking block's `thinking` field arrives in `thinking_delta` deltas. The thinking display setting decides what that text is.

| What the interface should show | Setting | Status | Text in the deltas |
|---|---|---|---|
| Nothing from the thinking blocks | `"omitted"` | Default on Claude 4.7 and later models and Claude Mythos Preview | None |
| An account of the reasoning | `"summarized"` | | A summary of the reasoning |
| Progress during tool use | `"updates"` | Beta | Only the progress updates that some models write between tool calls |
| Brief labels for the current work | `"titles"` | Beta | Short thinking titles, one per delta at most |

**Choosing `"summarized"`.** Timing depends on the model: the summary either streams during thinking or arrives once reasoning has ended. An interface that supports several models should allow for both.

**Choosing `"updates"`.** Only some models write these updates, and the setting does not stream the reasoning text.

**Choosing `"titles"`.** A title says what Claude is working on, and no delta holds more than one.

**Empty deltas.** Under `"omitted"` and `"updates"`, a block that holds reasoning still produces one or more `thinking_delta` events whose `thinking` string is empty, followed by the block's signature. Blocks that do carry text can open with empty deltas too, so an empty first delta does not prove that the block will stay blank.

**The signature.** Immediately ahead of `content_block_stop`, a `signature_delta` supplies the value the API uses to verify the block's integrity:

```sse
event: content_block_delta
data: {"type": "content_block_delta", "index": 0, "delta": {"type": "signature_delta", "signature": "EqQBCgIYAhIM1gbcDa9GJwZA2b3hGgxBdjrkzLoky3dl1pkiMOYds..."}}
```